**Do user-deleted projects always stay visible?**

*My sync job for Claude Enterprise spots deletions by watching `deleted_at` on projects from the Compliance API. It has always worked. Can I rely on it everywhere?*

It covers classic projects only. When a user deletes a classic project, one that bundles chats, the project remains in the list with `deleted_at` set.

A project in the new projects experience (`is_coordinated` is `true`) behaves differently. Once a user deletes it, the Compliance API no longer returns the project or its files, and the project's sessions are deleted along with it. There is no remaining list entry on which your job could see `deleted_at`, so that check misses these deletions.